A finance analyst who notices new cloud charges for bucket reads, writes, stored data, and key operations after a workspace starts sending data to the company's bucket should look to the cloud provider as the party billing them. Network transfer is added where it applies. Nothing matching shows up on an Anthropic invoice, since Anthropic asks no fee for the arrangement. This setup is called customer-owned storage, part of the Enterprise Frontier Safeguards (EFS) beta.